A developer checking whether an embedded Zoom meeting can offer Breakout Rooms, Waiting Room, Gallery View, Reactions or Raise Hand will find all five marked as supported. So are Audio/Video, Screen Share, Chat and Virtual Background, along with Cloud Recording, Closed Captions and Live Transcription. That twelve-item list comes from the Component View skill of the Zoom plugin and describes Zoom Meeting SDK Web Component View.